In-place draft editing in Claude works on drafts written in chat or Cowork, which open beside the conversation. The user highlights the passage that should change and types the change they want. Claude then edits that spot and leaves the rest of the draft alone, so the parts the user liked stay as they were.